**`create_file_with_content` and `get_file_content`: scopes seen in testing**

`create_file_with_content` is a Zoom MCP tool that, in the testing reported by the partner-built Zoom plugin's error reference, worked with the scope `docs:write:import` under user OAuth. A server-to-server (S2S) runtime error for the same tool surfaced `docs_import:write` aliasing instead. For the tool `get_file_content`, the missing-scope error observed in testing named `docs:read:export`.